**A handover conversation about Security posture data in the Compliance API**

Priya was taking over a reporting job from Tomás. The job covers Security posture, the claude.ai page that rates an organization's Claude settings against Anthropic's recommended controls.

She began by asking why the job reads from two places. Tomás said the Compliance API splits the data by the question being asked. The Activity Feed tells you what changed, when it changed, and who changed it. The results endpoint tells you what a control's result is at the time you ask, and it returns no history.

"Then one request to the endpoint gives me the whole company?" she asked.

"No. A call reads a single organization. We have six under our parent organization, so the job makes six calls."

Priya wanted to know whether two sources meant two scopes. Tomás said not necessarily. A Compliance Access Key with `read:org_audit` is accepted by both the feed and the endpoint. Otherwise the feed takes `read:compliance_activities` and the endpoint takes `read:compliance_org_data`.

Her last question was about a seventh organization, a Claude Console organization that the job skips. Tomás explained that adding it would yield nothing. Claude Console organizations, and organizations on plans other than Claude Enterprise, get no Security posture activities in the feed and a 404 from the endpoint. For an organization to produce data, it has to be on Claude Enterprise, Security posture has to be available to it, and its parent organization has to have the Compliance API enabled. The key also needs the matching scope.